An engineer writing a message validator finds it odd that something as essential as the version number travels in a metadata bag beside optional extras. She wonders whether the designers noticed.

They did. SEP-2575, "Make MCP Stateless" (created 2025-06-18), put formerly handshake-negotiated Model Context Protocol (MCP) values into per-request `_meta` fields, and listed the risk of overloading `_meta` over time among its open questions. It floated one possible distinction: required protocol-level fields such as `protocolVersion` might better live as top-level fields, while optional or extension-provided values would stay in `_meta`.

That distinction was a suggestion for broader discussion, and the SEP itself places `protocolVersion` in `_meta` under the `io.modelcontextprotocol/` namespace. She should not move it to the top level on the strength of that question; her validator should follow the current MCP specification.